**Which library does the quick start in Anthropic's `pdf-processing` example Skill use, and how much code is inline?**

In the "high-level guide with references" version of that Agent Skill, the library is pdfplumber, and the inline Python is three lines that pull the text from the first page:

```python
import pdfplumber
with pdfplumber.open("file.pdf") as pdf:
    text = pdf.pages[0].extract_text()
```

No other code appears in its `SKILL.md`, the main instruction file. Form filling is covered in `FORMS.md`, the full list of methods in `REFERENCE.md`, and common usage patterns in `EXAMPLES.md`. `SKILL.md` links to each of them, and Claude opens one only when the task requires it, so a plain text extraction can work from the quick start.